While reviewing a teammate's script, Dana notices a line that sets a header containing a date. The script looks up one person's membership in a Workspace. She wonders what the date is for and whether the request has to include it.

The header is `anthropic-version`. On the Claude API's Get Workspace Member endpoint, which is listed under beta organization endpoints, `anthropic-version` is a string header and it is optional. The reference example does send it, with the value `2026-10-21`:

```bash
curl https://api.anthropic.com/v1/organizations/workspaces/$WORKSPACE_ID/members/$USER_ID \
    -H 'anthropic-version: 2026-10-21' \
    -H "Authorization: Bearer $ANTHROPIC_API_KEY"
```

Dana can answer her own question in two parts. The endpoint does not require the header, and a script that sends `anthropic-version: 2026-10-21` matches the documented example for Get Workspace Member.